At a company that makes inventory forecasting software, every model call goes through an internal gateway that the platform team built. A developer wants an autonomous Claude agent for data cleanup, but its model calls have to take the same route.

This is one of two reasons to choose self-hosted Claude Managed Agents, the option in which you run both the service and the sandboxes. It fits when model calls must go to your own model gateway, Amazon Bedrock, Claude Models on Google Cloud (Google managed), or Microsoft Foundry. In the other two hosting options, cloud sandboxes and self-hosted sandboxes, the model is at Anthropic.

The second reason concerns storage: you must keep agents, sessions, and session history on your own infrastructure. Either need is sufficient alone. The developer's next step is to ask the company's Anthropic account team for access.